The Blackbaud MCP server is the component that the Blackbaud plugin's Claude marketplace listing credits with bringing a user's nonprofit data into Claude's AI workspace. According to that listing, the server securely surfaces three kinds of information: constituent details, event records and donation insights. The listing adds that a user gets this information "without writing a single line of code."